**Person or workload: picking a credential for ZDR checks**

Who or what runs the end-customer eligibility check for zero data retention (ZDR) decides how it authenticates to Claude Platform. From your own machine, sign in through the CLI. A role below developer is too low in either case; developer or higher is required. When a workload does the check, give it a Workload Identity Federation token scoped to `workspace:developer`. The check itself applies to certain models only.